# Troubleshooting: error objects from the text editor and tool search tools (Claude API beta Messages)

**Symptom.** Code that parses a beta `POST /v1/messages` response fails with a missing key when it reads `is_file_update` or `tool_references`.

**Cause.** Both result blocks hold a union in `content`, and one member of each union is an error object that lacks those fields.

A `text_editor_code_execution_tool_result` block can contain any of four things: an error object, a view result, a create result or a str_replace result. The create result has the type `text_editor_code_execution_create_result` and supplies the boolean `is_file_update`.

A `tool_search_tool_result` block has two possibilities. On success, `content` is a `tool_search_tool_search_result` whose `tool_references` array lists entries shaped like `{"type": "tool_reference", "tool_name": ...}`. Otherwise it is a `tool_search_tool_result_error`.

**Fix.** Branch on `content["type"]` first. This Python works on the parsed JSON body:

```python
inner = block["content"]
if inner["type"] in ("text_editor_code_execution_tool_result_error",
                     "tool_search_tool_result_error"):
    print(block["tool_use_id"], inner["error_code"], inner["error_message"])
elif inner["type"] == "tool_search_tool_search_result":
    names = [r["tool_name"] for r in inner["tool_references"]]
elif inner["type"] == "text_editor_code_execution_create_result":
    updated = inner["is_file_update"]
```

**Codes to expect.**

| `error_code` | Text editor | Tool search |
|---|---|---|
| `invalid_tool_input` | yes | yes |
| `unavailable` | yes | yes |
| `too_many_requests` | yes | yes |
| `execution_time_exceeded` | yes | yes |
| `file_not_found` | yes | no |

Each error object also has `error_message`, which may be a string or null, so logging code must tolerate `None`.